Data belonging to a Skill, one of Claude's packages of instructions and optional resources, is kept according to standard retention policy. This holds even though the feature has stable status, because being stable and qualifying for a retention arrangement are two separate properties. In Claude Platform's terms, Agent Skills is stable and is not eligible for zero data retention (ZDR).